**Can workers share our build server?**

*We have a big CI box with spare capacity. It holds deploy credentials, and I'd also keep the server API key there for scripts. Fine to run workers for self-hosted Claude Managed Agents on it?*

No, on both counts. The output of `cma-server-admin bootstrap` carries this warning:

```text
# the agent gets an unrestricted shell that runs as you and can reach anything you can
```

Whatever the worker's account can reach, the agent's commands can reach, and that would include your deploy credentials. Run workers in a container or VM that holds nothing you need to protect. Keep the server API key off any machine that runs workers too. Bootstrap gives workers their own credential, the environment key.